Plan to obtain IAM roles and Amazon Bedrock projects some other way when you manage Claude Managed Agents on Amazon Bedrock with Terraform, since the Anthropic provider creates neither. Confirming that a project is really there is also your job. The provider performs no existence check on the value, either `default` or an ID starting with `proj_`, that you give to `workspace_id` in a `platform = "bedrock"` block.